**Which token prices apply when nothing is configured?**

With no price entries at all, a self-hosted Claude Managed Agents server computes session costs from Anthropic's list prices as of that server's release. Suppose an operator wants a different rate for one model. Writing that model's ID with its quoted `input` and `output` prices, each expressed in US dollars per million tokens, changes that model alone, and the remaining models stay on their defaults. The setting that takes these entries is `pricing.models`, in the YAML settings file.